An animated picture sent to Claude contributes just its first frame, since Claude vision has no support for animations. The later frames go unused. Four file formats are accepted on the Claude API, each identified by a media type: `image/webp` for WebP, `image/gif` for GIF, `image/png` for PNG and `image/jpeg` for JPEG.